**Where do long reference material and sample files go in a plugin skill?**

They go in folders separate from the main skill file. Anthropic's create-cowork-plugin skill, from the knowledge-work-plugins repository on GitHub, recommends progressive disclosure for the skills in a plugin, which divides the content three ways:

- Core knowledge goes in `SKILL.md`, the file that each skill subdirectory contains.
- Detailed reference material goes in `references/`.
- Working examples go in `examples/`.

Its implementation guidelines add that the `SKILL.md` body should stay lean, under 3,000 words. If your skill covers a workflow and a long schema, the workflow essentials belong in `SKILL.md` and the schema details belong in `references/`.